Starting a prebuilt Zoom video session on a web page, and learning when the join succeeds, takes two calls in sequence. First, the page element with the id `container` is looked up and passed with the configuration object. Next, a listener that logs "Joined" is attached:

```javascript
uitoolkit.joinSession(document.getElementById("container"), config);
uitoolkit.onSessionJoined(() => console.log("Joined"));
```

Here `uitoolkit` is the Zoom Video SDK UI Toolkit library and `config` holds the session settings. The two methods, `joinSession` and `onSessionJoined`, appear in this order in the minimal example of the Zoom plugin's `ui-toolkit/web` skill.